**Q: Helm install, compromised Claude Enterprise MCP tunnel. Why does the log-saving command loop, and can I reuse it for our second install?**

**A:** The loop runs `kubectl logs` twice, once with `--previous=false` and once with `--previous=true`, appending both results to `~/tunnel-logs.txt`:

```bash
for p in false true; do
  (umask 077; kubectl logs -n mcp-tunnel -l app.kubernetes.io/instance=mcp-tunnel --previous=$p \
    --all-containers --prefix --timestamps --tail=-1 --ignore-errors --request-timeout=20s >> ~/tunnel-logs.txt)
done
```

For the second install, write to a different file name, and if it has another install name, use that in place of `mcp-tunnel`. Give log saving 1 minute at most. The files can hold sensitive data, so copy them to a safe system without delaying the shutdown of the stack.